Step 16 of the earnings-analysis skill in anthropics/financial-services, "Deliver Report," has Claude hand over a DOCX file named `[Company]_Q[X]_[Year]_Earnings_Update.docx`, all PNG/JPG chart files for reference, and optionally an updated XLS model if one is maintained. It adds a template for a brief user summary covering revenue, EPS, three takeaways, and new versus prior fiscal-year estimates. Among the template's lines:

```
Results: [BEAT / INLINE / MISS]
- Revenue: $X.XB ([beat/missed] by $XXM or X%)
- EPS: $X.XX ([beat/missed] by $X.XX)

Rating: [MAINTAINED / RAISED / LOWERED] [RATING]
Price Target: $XXX (prior: $XXX) - [+/-]XX% upside
```